# Design note: the bucket as the operational center of EFS on Amazon Bedrock

With Enterprise Frontier Safeguards (EFS), retained prompts and responses live in customer-controlled storage: an S3 bucket and a KMS key. For a platform serving Claude to end customers through Amazon Bedrock, several duties attach to that storage.

**Configuration is per project.** Every EFS end customer has a Bedrock project of their own, and the storage is saved on that project instead of the AWS account. The command is `aws bedrock put-project-data-retention-storage`, with `--project-identifier`, `--region`, `--model-provider anthropic` and `--storage-destination customer_managed`. Its `--storage-configuration` value holds `kmsKeyArn`, `s3BucketArn` and `s3BucketOwner`, the last being the ID of the bucket's owning account.

**Availability has a 24-hour limit.** An unavailable key or bucket must be restored within 24 hours. Past that point, every end customer using that bucket and key can lose access to the models that EFS covers.

**Review runs on a 7-day clock.** Possible misuse detected by automated review becomes a Safety Case, delivered as a file in `review-cases/` that lists the flagged transcripts. The bucket holder should read them, investigate, and save `review-responses/CASE_ID.json`, named with the Case's ID, within 7 calendar days of arrival. A confirmed violation is recorded with `determination` set to `violation` and up to four confirmed `policy_categories` copied from the Case, or `other` if none of them fits.

**Silence has a cost.** When Cases get no answer and Anthropic is unable to reach the platform, the affected end customer might lose access to EFS-covered models. Requests to restore it go to the platform's Anthropic account team.

Two routine tasks sit outside the bucket: watching each end customer's approval status, and checking new end customers against Anthropic's newest eligibility list.